A useful decision record lists the outcome, the people responsible with their committed dates, the unresolved points, and links to the original messages, with no added opinion. Claude Cowork's suggested thread-to-decision prompt requests each of these in turn. It asks for "what was actually decided", then "who owns each next step with the date they committed to", then "what's still open or contested". It tells Claude to append "decision, owners, open questions, links back to the source messages" to the decision log, and it closes by ruling out commentary in favor of "just the record".